One requirement falls on the person, one on the provider and one on the workload when preparing to federate with the Claude API. The person doing the configuration needs the Anthropic organization's admin role. The provider has to support OpenID Connect (OIDC) and expose its signing keys at a JWKS endpoint Anthropic can reach, although air-gapped clusters may supply a pasted JWKS document. The workload must be capable of getting an identity token from it. These are the prerequisites for Workload Identity Federation.